**Q: How can my Zoom App tell which part of the Zoom client it has been loaded in?**

Read the `runningContext` property on the object that `zoomSdk.config()` returns. The Zoom Apps SDK reference in the partner-built Zoom plugin, part of Anthropic's knowledge-work-plugins repository on GitHub, explains that one Zoom App can run in multiple surfaces within the Zoom client, such as a meeting sidebar or the main client panel. The running context is the name of the surface where the app is currently loaded.

```javascript
const configResponse = await zoomSdk.config({
  capabilities: ['getMeetingContext', 'getUserContext'],
  version: '0.16'
});

console.log(configResponse.runningContext);
```

The logged value is a string such as `'inMeeting'`, `'inMainClient'`, `'inWebinar'` or `'inImmersive'`.